An unaudited model upgrade, where existing prompts are pointed at a newer Claude model without review, can push spend up. Anthropic saw this in a support-desk evaluation. Prompts that had been written for Claude Opus 4.8 were run on Claude Opus 5, and each ticket cost more than before while accuracy did not change. Auditing prompts against the model now in use, for example with `/claude-api prompt-audit` in Claude Code, addresses text that was written for the older model.